**Q: I've read that Claude Code's privacy mod refuses a call only when my email appears alongside something like "User-Agent". So a WebFetch URL containing just my address passes, doesn't it?**

It doesn't. WebFetch is the exception to the two-word test. For shell tools, file writes and MCP tools, the privacy mod needs both the account's address and a word that declares who is calling. For WebFetch, the address in the `url` is refused with no second word at all, since the URL is what goes out. Encoding doesn't get around this: the mod counts the address in any letter case or percent-encoded.